Once a Bundle's attachment to a Slack channel or workspace is deleted, the Claude Tag API (beta, for Claude Enterprise organizations only) answers with a short confirmation object. A Bundle is a named set of access for Claude, and the attachment is a Bundle target. The target's `btgt_` ID appears twice, under `bundle_target_id` and under `id`, so either field identifies what was removed. Code can recognize the object by its `type`, `bundle_target_deleted`:

```json
{
  "type": "bundle_target_deleted",
  "bundle_target_id": "btgt_011CZkZpBv9yQd6wKhAr8MnU1CZkZwPd5fSj8tMxUr3ZcH",
  "id": "btgt_011CZkZpBv9yQd6wKhAr8MnU1CZkZwPd5fSj8tMxUr3ZcH"
}
```